`/privacy-legal:policy-monitor` is the policy-drift sweep in the privacy-legal plugin of Anthropic's claude-for-legal repository. It looks across the team's saved privacy impact assessments (PIAs), data processing agreement (DPA) reviews and triage results to find where the privacy policy no longer matches practice. When it finds such drift, it proposes edits to match reality.

```
/privacy-legal:policy-monitor
```